# Help-desk exchange: cutting off an engineer today

*An IT technician and an administrator discuss a departure from their Claude Enterprise (claude.ai) organization, which requires single sign-on.*

**Technician:** I can call the Admin API's sign-out-everywhere endpoint, `POST /v1/organizations/users/{user_id}/sign_out`. Is that enough?

**Administrator:** No. That operation, which is in beta, ends his sign-in sessions, trusted devices, and OAuth tokens for our organization, and it works whichever single sign-on mode we use. Nothing in it stops him from signing in again a moment later.

**Technician:** Then I'll only disable his identity provider account.

**Administrator:** Sessions that are already open might survive that. Do three things in order. Sign him out of the identity provider, sign him out of Claude, and then remove him or disable the account. Disabling is an option because we require single sign-on.

**Technician:** Can my script do the removal?

**Administrator:** Look at his role first. The API cannot modify or remove a member who holds an administrative role, such as owner or membership admin.

**Technician:** He also created two Admin API keys. Do they stop working once he is out?

**Administrator:** They keep working. Keys belong to the organization, and one created in claude.ai does not expire. Removing or deprovisioning him ends his personal access only.

**Technician:** He may have the secrets saved somewhere.

**Administrator:** A copied secret works for anyone. Create replacement keys, point the integrations at them, and delete his old keys after the switch.